**When a CI plugin eval is refused or waits at the trust prompt**

A CI job running `claude plugin eval` (Claude Code v2.1.269 or later) in a checkout directory that Claude Code has not already trusted reaches the first-run trust prompt. The job can be left waiting there, and if it can't ask at all, the run is refused and exits 1. Skipping the prompt is appropriate only when you'd be willing to run the plugin's code and test suite yourself. In that case add `--trust-plugin`, which stays off unless you pass it.